Suppose an organization calls a Claude model it has no access to, or sends a beta header for which it has not been enabled. Both look like permission failures, yet the Claude API does not normally label them 403. The unavailable model normally produces 404 `not_found_error`, while the beta header that isn't enabled produces 400 `invalid_request_error`.